So that any connector of the right kind will work, a skill in Anthropic's knowledge-work-plugins repository refers to a category of tool and leaves the product unnamed. There are two ways of writing that reference. One is ordinary wording such as "the CRM", "email", "the calendar" or "call transcripts", and this is what the sales plugin's skills use. The other, found in the files of many plugins in the repository, is the `~~category` placeholder, for example `~~email` or `~~CRM`.